A team lead notices that the team's shared agent acts differently on each developer's laptop. Everyone has personal Claude Code settings, and the agent picks them up. One engineer has resorted to renaming his own settings file before each run.

The Claude Agent SDK solves this with `settingSources` in TypeScript or `setting_sources` in Python. By default an agent loads user, project and local settings files; this list narrows loading to the sources it names. To use the project's shared settings and leave out user and local ones:

```typescript
const options = {
  settingSources: ["project" as const],
};
```

```python
options = ClaudeAgentOptions(
    setting_sources=["project"],
)
```

The option can exclude project settings in the same way, by leaving that source off the list. The team should know that the list also decides which CLAUDE.md files load.